**`no longer leads where it did` and `Could not confirm that working directory "<cwd>" is the directory that this command was permission-checked in`**

Claude Code lists one short recovery for both of these messages: ask Claude to try again. In the second message, `<cwd>` stands for the working directory, which Claude Code could not match to the directory where the command's permission check took place. The fix applies in the Claude Code CLI, the Desktop app and cloud sessions.